**Decision guide: paying for posts or paying for sales with Hermoso Creators & Affiliates**

Hermoso Creators & Affiliates, found in the Claude marketplace at claude.com/marketplace/plugins/hermoso-creator-campaigns, is a plugin for affiliate programs, influencer marketing and UGC (user-generated content) campaigns. The questions below match a brand's goal to what the plugin's listing describes.

**Does the brand want to pay creators for posting about it?** That is a creator campaign, and the run-creator-campaign skill sets one up and runs it. The skill's work includes writing the brief and selecting a payout model. A brand that wants pay tied to audience can choose per 1,000 verified views, and one that wants pay tied to its own approval can choose per approved post. A pool is the third option.

**Does the brand want to pay when something sells?** An affiliate program fits that goal, because it pays commission on sales, according to the listing.

**Should anyone be able to ask to take part?** In an affiliate program, applications come through a public page that anyone can use. Approval still matters, since the code and the tracked link go to each approved affiliate.

**Should commission continue after the first purchase?** The listing says it can. A customer's later payments can go on earning commission for as long as 60 months.